**External Storage activation: refused bucket details**

Activating External Storage through the Admin API asks Anthropic to check an Amazon S3 bucket for Enterprise Frontier Safeguards (EFS, in beta) customer-owned storage. An External Storage is Anthropic's record of the bucket. Anthropic can refuse the bucket's AWS account ID, its bucket name, or its region. In that case the activation request returns a 400 error that carries no `error.details.error_code`, and the error's `message` tells you what to do.